**An expired or invalid auth token**

Users who connect the Claude for M365 add-ins through an LLM gateway get their gateway URL and API token from their IT team, so that team is the one to confirm the token when it stops working. An invalid or expired auth token, whether on a gateway or on a direct connection to Bedrock, Vertex AI, or Foundry, is reported as 401 Unauthorized, "Authentication failed", or "Invalid authentication token".